**Helius (Claude marketplace plugin)**

Helius is a plugin listed in the Claude plugin marketplace, at claude.com/marketplace/plugins/helius. Its subject is development on Solana, a blockchain. The listing's description opens with the words "Build on Solana with Helius", which state the plugin's purpose: it is meant for people who are building on the Solana blockchain and doing that work with Helius.